**Opening the email demo at localhost:3000**

The browser address `http://localhost:3000` is where a user views Anthropic's Email Agent Demo, a Claude Code SDK sample email client that should run only on a personal machine. The application has to be started before that address is opened. With npm the start command is `npm run dev`, and with the Bun runtime it is the following:

```bash
bun run dev
```